**Q: Exact-match grading: how does it go wrong, and how much can it matter?**

Exact-match and substring graders can mark right answers wrong over trivial surface differences, warns the audit checklist in Anthropic's eval-audit-and-sweep skill. It lists whitespace, casing, boolean or numeric formatting (`4` vs `4.0`, `96.12` vs `96.124991…`), markdown fences, units, thousands separators and a full sentence wrapped around the answer as causes of these false negatives. On scale, the checklist says re-audits of public benchmarks have moved reported accuracies by tens of points once grading rigidity was relaxed. Its recommended remedies are normalising both sides before comparing, or accepting any of a small set of equivalent forms.